Precise location data refers to location inferred from signals such as GPS, Wifi or Bluetooth. Anthropic currently does not collect this kind of data from its users. On commercial products such as Claude for Work and the Anthropic API, the location that is used is coarse-grained: city/region level for features like web search, and country/region level for security and anti-abuse purposes.